An older coding agent at a wedding-planning marketplace still runs on Claude Fable 5.1, and the developer wants a reference point for judging whether its spend is reasonable. The measure that fits on Claude Platform is cost per completed task, which is how Anthropic advises comparing models, in place of per-token price.

Anthropic has one such figure for this model. On its subset of SWE-bench Pro, a benchmark of long software-engineering tasks, Claude Fable 5.1 solved 92.3% of problems for $1.19 USD per solved task. The count is over 478 problems, and it comes from a single run at the model's default effort on August 26, 2026.

The developer can compute the matching number for the marketplace's tickets by dividing spend by tasks solved. The benchmark figure is a guide only: it rests on one run of a public benchmark whose tasks models might have seen in training.